On her Ubuntu workstation, a data journalist has the browser that was installed as a snap package, and she wonders whether it will do for a sample project in which Claude reads web pages. For the Browser Toolset Quickstart in anthropics/claude-quickstarts, it will not. The quickstart needs a Chromium binary, which it takes from the `CHROME_PATH` environment variable or from `google-chrome` or `chromium` on the `PATH`. Ubuntu's snap-packaged Chromium cannot open a profile under `/tmp`.

The quickstart's README gives two fixes. She can install Google Chrome's `.deb` package, or she can point `CHROME_PATH` at a Chromium build that is not a snap. With either one in place, she can run the example task:

```bash
python run.py "Open example.com and tell me the heading"
```